Imports that worked on `0.x` of the Anthropic Python SDK can break on v1, since several deprecated aliases and exports are gone. Transport and proxy types now come straight from `httpx2`: use `BaseTransport` for `anthropic.Transport`, `Proxy` for `ProxiesTypes`, and `AsyncBaseTransport` for `anthropic._types.AsyncTransport`. In `anthropic.types.beta`, `BetaRequestDocumentBlockParam` takes over from `BetaBase64PDFBlockParam`. In `anthropic.lib.tools.agent_toolset`, the constant formerly imported as `READ_MAX_BYTES` is replaced by `DEFAULT_MAX_FILE_BYTES`.

```python
# Before (0.x)
from anthropic.types.beta import BetaBase64PDFBlockParam

# After (v1)
from anthropic.types.beta import BetaRequestDocumentBlockParam
```